**Q: Is it true Claude Fable 5 worked for hours unattended on Base44's system prompt and the changes shipped the same day?**

Yes, by the account in Anthropic's July 2026 customer story. Base44 asked Claude Fable 5 to rebuild the Base44 system prompt, which has hundreds of permutations and had been a job only for the company's most senior engineers. The work began with about an hour of back-and-forth questions. Claude Fable 5 then ran on its own for four hours and returned 90% to 95% of what the team needed. Base44 used its A/B testing infrastructure to measure the changes and shipped them that afternoon.